A consultant preparing a client demo needs just a handful of agents on screen, not the entire list. His first idea for a second, empty example is to set the limit to zero.

The setting he wants is `max_items`, an optional number argument of the `anthropic_beta_bedrock_agents` data source in the Anthropic Terraform provider (public beta). It sets the maximum number of items to fetch, so this block fetches at most five agents:

```hcl
data "anthropic_beta_bedrock_agents" "demo" {
  max_items = 5
}
```

Zero will not give him an empty list. If `max_items` is unset or 0, all items are fetched, so `max_items = 0` behaves the same as leaving the argument out. A cap takes effect only when he supplies an actual limit such as the 5 above.